**Measuring the way to a cheaper agent, with a chance to say no first**

Guessing whether a smaller model or a reworded prompt will hold quality is unreliable, so the alternative is to run each candidate on an evaluation set and compare the numbers. Those runs cost money, which makes a review step useful: the user answers four questions, reads a proposed plan, and nothing is spent until the plan is approved. On Claude Platform, this search over effort level, model and prompt edits is the Claude API skill's `hillclimb` command.